To be asked before Claude Code edits a file or runs most commands, a user in the terminal or VS Code has to leave the default auto mode, which skips routine prompts. Repeated presses of Shift+Tab step through the modes, and the right one is active when "manual mode on" appears in the status bar. Claude Desktop offers the same choice in its mode selector under "Manual." The setting is called manual mode.